**Q: My understanding is that the keyword research skill in the Semrush plugin for Claude is built around Semrush's Keyword Magic Tool. Correct?**

That's correct. The `semrush-keyword-research` skill in the Semrush Skills - Automations.app plugin, listed in the Claude marketplace, plans research in the Semrush Keyword Magic Tool. The listing describes two further steps: it filters keywords by intent and relevance, and it turns seed topics (the starting subjects you begin research from) into prioritized page opportunities. Comparisons against competitors belong to a different skill in the same plugin, `semrush-keyword-gap`, which plans Semrush Keyword Gap comparisons and prioritizes missing or weak terms.